A data-pipeline copilot measures each request before sending it by passing the same parameters to a sizing call. The developer has two surprises: asking for a summary in that call changes nothing, and occasionally the call fails with a 400.

The sizing call is the Claude API's token counting endpoint, and the summary option is `compaction`, the parameter for on-demand compaction (beta header `compact-2026-09-04`). Token counting ignores that parameter, which explains the first surprise.

The failures come from one exception involving async tools, whose `tool_result` blocks can have `status: "running"`. When a token counting request sets `compaction` and its `messages` include such a block, it gets the same 400 error that a real compaction request would. Since the endpoint otherwise disregards the parameter, the copilot can simply leave `compaction` out of its counting calls.